**The `REPO` and `PR NUMBER` lines in a Claude Code Action prompt**

`REPO` and `PR NUMBER` are two context lines that the solutions guide for Claude Code Action (`docs/solutions.md` in `anthropics/claude-code-action`) advises always placing at the top of the action's `prompt` input. Claude Code Action runs Claude Code on GitHub pull requests and issues. The first line is filled from `${{ github.repository }}` and the second from `${{ github.event.pull_request.number }}`. The instructions for the particular task come after them:

```yaml
prompt: |
  REPO: ${{ github.repository }}
  PR NUMBER: ${{ github.event.pull_request.number }}
  [Your specific instructions]
```